**I'm new to measuring this stuff. How do I time the planning, design and build stages to see where work is stuck?**

Anthropic's "The path to an AI-native SDLC: where and how to start" (December 17, 2026) gives a start point, end point and data source for each. Plan runs from request created to requirements approved, and the data comes from your tracker. Design is timed from requirements approved to spec approved, using the tracker or design docs. Build and test covers ready to build through PR (pull request) ready for review, drawing on the tracker and PR history. Comparing these with later stages shows where the longest wait is.